# Questions and answers: comparing bids and quotes with Claude

**I have three contractor bids, not software proposals. Does Claude's comparison workflow still apply?**
Yes. Any set of competing proposals works, whether it comes from software vendors, insurers or contractors. Claude reads unstructured documents, extracts what matters for the decision, and creates a structured comparison that you can use immediately.

**How do the bids get into the chat?**
Drag the files directly into the conversation, or click the (+) button in the chat to upload them.

**My team wants a written recommendation rather than a spreadsheet. Is that possible?**
After the comparison is done, continue the conversation and ask Claude to draft a decision memo. Claude synthesizes the comparison data into a recommendation document that can be shared with a CFO or a team, and that communicates the trade-offs clearly.

**What should the memo request contain?**
Name the parts you want covered. A complete request reads: "Write a memo recommending which vendor we should choose. Include the cost comparison, why this vendor fits our needs better than the alternatives, what we're giving up by not choosing the others, and what we need to negotiate before signing. Make it professionally formatted and include visual elements like tables or charts, if needed."

**Would that memo request work for insurance quotes?**
The workflow is the same: upload the quotes, have Claude compare them, then ask for the memo as a follow-up prompt.